Yuki looks after observability at a logistics firm. Her Rust monitor checks when Anthropic telemetry last arrived at its destination and when it last failed, and after an upgrade those values are no longer where her code looks.

Version 0.2.0 of the Anthropic SDK for Rust, released on 2026-12-16, added support for telemetry destinations outside beta. As a breaking change, it removed deprecated fields from the beta telemetry destinations resource, which took on the same fields as the generally available API and stopped sending a beta value by default.

Yuki has two edits to make. She reads `last_error`, `last_error_at` and `last_success_at` under `delivery_health.traces` instead of directly under `delivery_health`. In the code that confirms a deletion, she reads `telemetry_destination_id` from `BetaDeletedTelemetryDestination`, which has that field instead of `id`.